A veterinary clinic group is holding its first formal reviews, and Hannah, the practice administrator, has been stitching together forms by hand: one for staff to describe their own year, one for supervisors, and notes for the meeting where ratings get compared.

Those three pieces match what the `/performance-review` skill provides. It comes with the Human Resources plugin for Claude Cowork and structures a performance review with templates for a self-assessment, a manager review and calibration prep. Hannah adds the Human Resources plugin and opens `/performance-review` in Claude.

The skill is a starting point. If an admin manages plugins and this one isn't available to her yet, Hannah can still ask Claude to build her own `/manager-review` skill from a folder of review documents, because that prompt works without the plugin.